Eight functions stand between an offline SRE Agent panel and a working Claude Managed Agents app. They cover the environment, the log that gets uploaded, a skill, the agent itself, a session, the loop over the event stream, handlers for the custom tools, and deleting a session. Claude Code fills in all eight during Part 1 of Ship Your First Managed Agent, a workshop in Anthropic's anthropics/cwc-workshops repository.